A web developer is trying out a tool server on his laptop. It talks to clients over HTTP, and he wants to know which settings to check before leaving it running on his machine.

His project is an MCP server using the streamable HTTP transport, which carries two-way communication over HTTP. For streamable HTTP servers running locally, the mcp-builder skill in the anthropics/skills repository lists three measures under DNS rebinding protection in its MCP best practices reference:

- Enable DNS rebinding protection.
- Validate the `Origin` header on all incoming connections.
- Bind to `127.0.0.1` rather than `0.0.0.0`.

So he turns the protection on, adds a check of `Origin` to every incoming connection without exception, and changes his bind address from `0.0.0.0` to `127.0.0.1`. The recommendation is stated for the locally running streamable HTTP case, which is his situation.